**Why Claude ends its turn although a Stop hook exited 2**

Suppose a Claude Code `Stop` or `SubagentStop` hook exits 2 in order to keep the work going, yet Claude or the subagent finishes its turn anyway. One cause to check is the JSON that the hook prints. A `continue: false` setting in that JSON wins over exit code 2 on events like these, and the fix is to leave the field out. The same combination does not undo a block on `PreToolUse`, where an exit-2 hook stops the tool call with the field or without it.